When an OAuth token for a Model Context Protocol (MCP) server expires, Claude Code tries to renew it on its own and asks the user to authenticate again if that attempt fails. Gaining new scopes is a separate case: the user may have to authorize the server again, and the server's documentation shows which scopes are required. Both cases, "Token expiration" and "Scope issues", are described in the authentication reference of the plugin-dev toolkit's mcp-integration skill.